`transparency_log_leaf_index`, an event's position in the beta transparency log, is missing from an Access Transparency event on the Compliance API Activity Feed in only two cases. One is while the organization is not enrolled in Access Transparency: before enrollment, or between an un-enrollment and a re-enrollment. The other is when the event was recorded before the organization's log was created, which includes earlier history for organizations enrolled before the log was introduced. An index-less event dated after log creation and inside an enrolled period is not expected.